A second, third, or tenth message in a Claude Managed Agents (beta) session on your Kubernetes cluster lands in the same sandbox as the first. Even if the pod stopped during an idle stretch, the new message brings up a pod on the `/workspace` volume the session used before, since that volume is kept until the session ends. In Anthropic's `cma-sandboxes` Helm chart, this behavior is called session affinity.